Last month Amara built an inventory lookup tool for her shop's assistant on the Claude API. It took two pieces of work: a JSON schema telling Claude what the tool accepts, and the function that runs the lookup. Now she wants the assistant to edit product description files, and she has started drafting another long schema.

She can stop drafting. For an ordinary custom tool, the developer writes both halves, schema and implementation. Claude's built-in text editor tool splits the work differently: Claude already knows the schema for its file operations, so Amara writes only the implementation. That means functions that handle Claude's requests to create files, read directories, replace text and so on. Her requests still need a small schema stub with a `type` and a `name` identifying the tool, but the full JSON schema is not hers to write.